A marketing analyst starts a Slack group DM with two colleagues and Claude to pull last month's campaign numbers from the company's data warehouse. Claude can't reach it, although the same request works in the team's analytics channel, and the analyst suspects his own login is the problem.

His login isn't involved. In a group DM, Claude Tag (Claude working in Slack) uses the connections an admin set for the workspace and the organization. In a channel, its reach comes from the connectors, repositories and plugins an admin applied to that channel, its workspace or all of Slack, so one channel can have more access than another place does.

The analyst can repeat the request in the analytics channel, or ask an admin whether the warehouse connection should be set for the workspace or the organization, which is where a group DM gets its access.